**Q: Surely if I spell it out, like "I want to complete all 5 tasks for Tesla," the initiating-coverage skill lets Claude run the whole pipeline in one go?**

A: It doesn't. Even an explicit request for all 5 tasks or the entire workflow leaves the single-task rule in place. In that case the initiating-coverage skill, the equity research initiation skill in anthropics/financial-services, tells Claude not to chain the tasks together and to explain that the skill currently supports executing one task at a time. Claude then offers a starting point. The scripted reply closes with "Would you like to start with Task 1 (Company Research)?" Each of the remaining tasks needs its own request from you afterward.